**`forceLoginGatewayUrl` together with `forceLoginMethod: "gateway"`**

In Claude Code, `forceLoginGatewayUrl` (the cloud gateway's address) and `forceLoginMethod: "gateway"` (send people to a gateway instead of a first-party login) each change how `/login` starts. When either one is set in a managed source on the machine, such as `managed-settings.json`, `/login` goes straight to the Cloud gateway screen and shows no login-method picker. Administrators should set both keys so that the screen connects.

```json
{
  "forceLoginMethod": "gateway",
  "forceLoginGatewayUrl": "https://claude-gateway.example.com"
}
```